To tell an MCP (Model Context Protocol) server that it can accept a task handle in place of a final tool result, a client adds an entry to its per-request capabilities. SEP-2663, the Tasks Extension proposal created 2026-04-27 (Final, kept as a historical record), illustrates this with a call to a `hello_world` tool:

```json
{
  "jsonrpc": "2.0",
  "id": 2,
  "method": "tools/call",
  "params": {
    "name": "hello_world",
    "arguments": {},
    "_meta": {
      "io.modelcontextprotocol/clientCapabilities": {
        "extensions": { "io.modelcontextprotocol/tasks": {} }
      }
    }
  }
}
```

The capability travels in `params._meta`, and the extension it names is `io.modelcontextprotocol/tasks`.